**"Server busy reading large transcripts" in the Compliance API**

Server busy reading large transcripts is a 429 response that the Claude Compliance API's local session messages endpoint, `GET /v1/compliance/apps/sessions/local/{session_id}/messages`, might return on a very large session. Local sessions are those that run on users' machines. Despite its 429 status code, this response is not a rate limit, and it is not a limit on your organization. It comes from no request budget, and no other endpoint returns it.